Two requests landed on Diego's desk. One customer wants build notifications to keep flowing for six months. Meanwhile, his new CI server is used only by coding agents that each follow one run and then vanish.

The MCP Events Extension (SEP-3415, 2026-10-05) gives advice for both. Webhook subscriptions are created with `events/subscribe`, where `ttlMs` suggests a lifetime and the server's `refreshBefore` grants one. A subscription that needs to outlive about a day is better modelled as an explicit no-expiry request, `ttlMs: null`, than as a very long finite TTL (time to live). Beyond a day, refresh savings approach zero while the retention burden keeps growing. A server that grants no expiry takes on obligations, including persistence across restarts.

For the CI server, which expects only short-lived subscribers, Diego can reasonably cap grants at minutes to an hour.